`protocol_template` and `template_source` are the two fields in which Step 2 of the clinical-trial-protocol Claude Code skill, from Anthropic's anthropics/healthcare repository, saves its choice of protocol template. Both go into `waypoints/intervention_metadata.json`. The first holds the template's path, and the second says whether it came from the `assets/` folder or from the user. The skill shows the alternatives this way:

```json
{
  "protocol_template": "assets/[name].md" or "[user-provided-path]",
  "template_source": "directory" or "user_provided"
}
```